A data engineer at a hedge fund is about to write the main file for her first Claude add-on and asks what it must contain at minimum.

According to the skill-creator skill in Anthropic's financial-services repository, every skill (a self-contained package extending Claude's capabilities) has a `SKILL.md` file with two required parts. First comes YAML frontmatter, with required `name` and `description` fields. Then comes a Markdown body with instructions and guidance for using the skill. The skill-creator file itself opens this way:

```
---
name: skill-creator
description: Guide for creating effective skills. This skill should be used when users want to create a new skill (or update an existing skill) that extends Claude's capabilities with specialized knowledge, workflows, or tool integrations.
license: Complete terms in LICENSE.txt
---
```

The guide notes that the body is loaded only after the skill triggers, if it triggers at all.